The CAD administrator at a small machine shop is nervous about letting an automated tool loose on the released model of a fixture that production depends on. If something goes wrong, who undoes it? With the design-space-explore skill in Anthropic's Claude for Manufacturing plugin, the original is meant to stay untouched. Step 7 of the skill tells Claude never to modify the base model, the engineer's existing Autodesk Fusion design, in place. Every variant is created as a new document or as a clearly named configuration of the base. Because the base never changes, there is nothing to approve or roll back on it. Claude also states what was created and where, so the administrator can find each new document and confirm what was added.